**I set `time_bucket_width=1d` on Claude's usage analytics endpoint and expected days in calendar order, but they're all jumbled. What did I miss?**

You also need `order_by=time`. In the Usage and Cost Analytics API (beta), `time_bucket_width` only splits rows into UTC buckets, and the rows are still ranked by a metric across the whole range. A time series takes both parameters together.

With both set, rows arrive one bucket after another. The newest bucket leads by default, and `order=asc` starts from the oldest instead. Inside any one bucket, the largest rows come first. For a daily series per model that runs from earliest to latest, use these query parameters:

```text
time_bucket_width=1d&order_by=time&order=asc&group_by[]=model
```